**`--hook-concurrency`, `spawn-runner` hooks and exit status 108**

`--hook-concurrency` limits how many `spawn-runner` hooks run at once per orchestrator on the Claude Code self-hosted runner, and its default is 4. Claude Code 2.1.330 (November 20, 2026) changed these hooks to start while earlier ones are still running. If a hook can't run beside another, set the limit to 1:

```text
--hook-concurrency 1
```

That release also gave status 108 a meaning for checkout hooks: exiting with it stops the session's start at once, and other runners aren't tried.